**Questions about token expiry in GitHub Actions jobs that use WIF**

These answers apply to jobs that call the Claude API through Workload Identity Federation (WIF), where an Anthropic SDK exchanges a GitHub OIDC identity token for a short-lived Anthropic access token.

*How long does the token from GitHub last?*
About 5 minutes after GitHub issues it. The limit belongs to each individual token.

*Can a job get a new one an hour in?*
Yes, as long as the job is still running. The endpoint in `ACTIONS_ID_TOKEN_REQUEST_URL` remains usable from the job's first step to its last.

*Does the SDK keep using the JWT that it read at startup?*
It does not. Every time the SDK refreshes the Anthropic access token, it opens the file named by `ANTHROPIC_IDENTITY_TOKEN_FILE` again. A job that outlasts the Anthropic token's lifetime therefore needs fresh contents in that file. Repeat the OIDC fetch step at intervals, or put it in a background loop.

*Is rewriting a file the only approach?*
There is a second one. The SDK accepts a token provider that calls `ACTIONS_ID_TOKEN_REQUEST_URL` itself, and the file path then goes unused. Java is the exception: this option is unavailable there, so a long Java job keeps the file up to date.

*If an exchange is refused, will the error explain why?*
No. Every denial looks the same, regardless of which check failed: status `401`, type `authentication_error`, message `Authentication failed`. For the cause, open the authentication history page in the Claude Console at `platform.claude.com/keys/workload-identity?tab=history`. In most cases the entry for that attempt shows the deny reason.